**How large has this threaded conversation grown?**

After many turns on a Claude message thread (beta), a continue request carries only the newest messages and a reference to the previous response. That body can't be handed over for measurement as is, because `thread` causes a 400 there. Build a separate request holding every message so far, the `system` prompt, and the `tools`, with `thread` removed, and send it to token counting.